**Linking accounts and projects for Claude user profiles: the limits of self-service**

A user profile represents one of your end customers, and its ID travels with the requests you send to Claude on that customer's behalf. On Amazon Bedrock and on Claude Models on Google Cloud (Google managed), the profiles live in an Anthropic organization on another platform, usually the Claude API. A link connects that organization to the place your requests come from: an AWS account for Amazon Bedrock, or a Google Cloud project for the Google managed offering.

The Verification Portal, where many of these links are made, enforces two limits. First, it turns away any AWS account or Google Cloud project that already has a link to a different organization. Second, it caps the number of accounts or projects you can link.

Both limits lead to the same remedy. If an account or project is tied to the wrong organization, your Anthropic account team is the route for moving it, since you can't unlink it yourself and the portal won't accept it for a second organization. If you have reached the cap and need further links, the account team handles that request too.

These limits matter at request time. On both platforms, user profile IDs should come only from accounts and projects you have linked, and they should be IDs of profiles you created. A request that succeeds is no evidence that the ID belongs to one of your profiles. A team that hits the cap should therefore ask for more links and keep user profile IDs out of traffic from the unlinked account or project in the meantime.